Getting from scattered contractor payments to a finished 1099 prep list takes four stages in one sample workflow from Anthropic. Payments are first gathered from every source, then merged so that each payee appears once with a single total. Those totals are tested against a USD 600 threshold, each payee is checked for an IRS Form W-9, and the resulting list goes to the business owner. This sequence structures `year-end-1099.md`, the worked example for the tax-season-organizer skill in the Small Business plugin.